A teacher preparing a lesson on visual style wants sample aesthetic statements to show her class, and she needs to know whether the short ones she found represent the full expected length.

She found them in the canvas-design skill in Anthropic's anthropics/skills repository, which instructs Claude to write a design philosophy (an aesthetic movement) before creating artwork. The skill gives five examples: "Concrete Poetry", "Chromatic Language", "Analog Meditation", "Organic Systems" and "Geometric Silence". Each has a one-line statement of the philosophy and a short description of its visual expression. They are not full length. A note after them says: "These are condensed examples. The actual design philosophy should be 4-6 substantial paragraphs." She can present the five as illustrations of range, while telling students that a real philosophy under the skill runs four to six substantial paragraphs.